**Yesterday a refresh-only plan showed an extra workspace on our federation rule. Today it shows nothing. Was it reverted, and who added it?**

The silence doesn't mean that it was reverted. When someone enables a federation rule in another workspace outside Terraform, this command shows the added workspace in the rule's `workspace_ids` attribute:

```bash
terraform plan -refresh-only
```

The next `terraform apply` saves the new list in state, and from then on no plan shows the change. The Anthropic Terraform provider doesn't disable the rule in that workspace. If an apply ran in between, that explains the empty result.

To learn who did it, use the Compliance API, which records each such enabling or disabling of a rule and who made it.